# How to give Claude Code diagnostics for TypeScript and JavaScript

A code intelligence plugin connects Claude Code to a language server, the program that reports errors in your code. For TypeScript and JavaScript the plugin is `typescript-lsp`. These steps are for a terminal session, and their order is fixed: binary, then plugin, then a check that the server starts.

**1. Install the binary.** The plugin needs `typescript-language-server`, which comes from npm:

```
npm install -g typescript-language-server typescript
```

The binary has to be on the `PATH` of the shell from which you launch `claude`. Check it in that shell:

```
which typescript-language-server
```

In PowerShell, use `Get-Command typescript-language-server` instead. For any other language, the plugin's README gives the command that installs its binary.

**2. Install the plugin.** It comes from Anthropic's official plugin marketplace. Run `claude` and enter this at its prompt:

```
/plugin install typescript-lsp@claude-plugins-official
```

A panel opens. Select **Install for you (user scope)** and wait for `Plugin is now active.`, which marks the end of the install. The same command works for other languages once you swap `typescript-lsp` for that language's plugin name.

**3. Confirm the server starts.** Ask Claude to put a type error into a TypeScript file and then fix it. Look under the edit that introduced the error for a line of this form:

```
Found N new diagnostic issues in M files (ctrl+o to expand)
```

That line means the language server started.